**Shift handover: key replacements on the Kubernetes cluster**

You're inheriting two jobs on our self-hosted Claude Managed Agents deployment, which we're upgrading from 0.17.0.

*Job 1, before the upgrade: retire the sample server API key.*

- Turn off Argo CD's automated sync first. Left on, it can undo your edits and restart what you stop. It stays off until everything runs again and Argo CD's source matches what you deployed.
- Stop clients and our own workers, with no session running, then wait 1 minute longer than `sandbox.idleTimeout` so that sandboxes save their memory store files. The default wait is 6 minutes; on 0.15.0 or earlier it would be 31.
- Put the new key in `CMA_SERVER__API_KEY` in the `cma-server-keys` Secret (`cma-onprem-server` where objects have the earlier names). Touch no other value: the encryption key lives in that Secret too.
- Capture the logs, because the restart erases them:

```bash
kubectl -n cma-server logs -l anthropic.com/role=server --prefix --tail=-1 > incident.log
```

- Scale the server's Deployment to zero, wait until its pods are gone, and scale it up again. Then give clients the key and start them and the workers.
- Check the logs for misuse, revoke any environment key we don't recognize, and inspect agents and vault credentials for changes.

*Job 2, during the upgrade: replace the key that signs workers' tokens.* We rotated the encryption key over a possible leak, so anyone with the earlier key and an old backup can still sign those tokens. Right after the database backup, with every server stopped, run:

```sql
DELETE FROM store_config WHERE key = 'worker_token_key';
```

The new release creates another key when it starts.